A library's digital-archive team has a wish list for an assistant on AWS. It should fix typos in catalog files, remember each librarian's conventions, operate an old desktop cataloging program, and look up authors online.

Claude in Amazon Bedrock (the `bedrock-mantle` endpoint) supports tool use, and most of the list maps to supported tools:

| Wish | Tool | On `bedrock-mantle` |
| --- | --- | --- |
| Fix files | Text editor tool | Supported |
| Remember conventions | Memory tool | Supported |
| Operate the desktop program | Computer use tool | Supported |
| Look up authors online | Web search, web fetch | Not available |

The Bash tool and Browser use tool are supported too. Web search and web fetch are server-side tools, and that whole group is missing on this endpoint, including code execution and advisor. Programmatic tool calling is also unavailable. The author lookup therefore can't depend on web search or web fetch.